Noor's team builds a browser-based coding workspace that embeds Claude Code and sends its model traffic to Amazon Bedrock. While writing the product's setup guide, she assumes telemetry is off automatically, as it is when her colleagues use Bedrock directly.

That assumption fails in her setup. Claude Code applies an automatic telemetry opt-out on third-party providers such as Amazon Bedrock, Claude Platform on AWS, Google Cloud's Agent Platform, and Microsoft Foundry. Her workspace, however, sets `CLAUDE_CODE_PROVIDER_MANAGED_BY_HOST`, the variable used by host platforms that manage provider routing on Claude Code's behalf. With it set, Claude Code skips the automatic opt-out.

Telemetry then follows the standard `DISABLE_TELEMETRY` opt-out. Noor's guide should say that turning telemetry off in the workspace depends on `DISABLE_TELEMETRY`, not on which provider serves the model.